The Platform Zero Data Retention terms should not be accepted by a vendor that uses Claude on a cloud platform until it has contacted its Anthropic account team. The team might need to set up access first. Using a cloud platform doesn't change where the vendor creates user profiles and enrollment links, which let its customers apply to Anthropic for zero data retention (ZDR): both are created from an organization on the Claude API.